**When pausing is the wrong move**

A real-estate research agent hangs at odd moments. Its loop sleeps whenever Claude asks to pause, including once when nothing was in progress and once when the same response also requested a quick address lookup.

In an async tool loop on the Claude Messages API, the `wait` tool (type `wait_20261101`) is held, or left unanswered, only in one case. Two situations call for an immediate answer:

- Claude calls only `wait` and no call is running: answer right away.
- Claude calls `wait` together with another tool: answer every call right away, because holding the wait call would delay the other tool's first result.

In Python, with `calls` holding the response's `tool_use` blocks, a nonzero hold limit is set only for all-wait responses:

```python
limit = 0
if all(call.name == "wait" for call in calls):
    limit = 600
```

This applies on models that support async tools.